Thinking blocks in a tool loop are mandatory input on the Claude Messages API. A thinking block is the part of a response that comes from Claude's reasoning, holding a signature and either a summary or no text. Whenever the loop returns tool results, the request has to carry those blocks as well. They go back exactly as they arrived, with no edits. The rule covers empty blocks too: a block whose `thinking` value is `""` is sent like any other.